Four ID prefixes appear when a SPIFFE workload is wired to the Claude API. `fdis_` marks the federation issuer, `svac_` the service account the workload maps to, and `wrkspc_` the workspace. Those three come together in a single object:

```json
"issuer_id": "fdis_...",
"target": {"type": "service_account", "service_account_id": "svac_..."},
"workspace_id": "wrkspc_...",
"oauth_scope": "workspace:developer"
```

That object, shown in part with an example `oauth_scope`, is the Anthropic federation rule. The fourth prefix, `fdrl_`, belongs to the rule itself, and the workload receives that ID through `ANTHROPIC_FEDERATION_RULE_ID`.